Only the treasurer is meant to sign a new services contract, yet the draft board approval says that "officers" may sign and never identifies the contract itself. The contracts manager reviewing it wants to know how to tighten it.

Two drafting notes in the `/written-consent` skill, from the corporate-legal plugin in Anthropic's claude-for-legal repository, apply. The first concerns authorized signatories: when a specific officer needs authority for a specific thing, the resolution should name that officer instead of just saying "officers". The second concerns exhibits: if a document is being approved, it should be attached as an exhibit and referenced in the resolution. The notes give the reason in one sentence: "The consent is only as useful as its specificity." Here the resolution would name the treasurer, attach the contract as an exhibit and refer to that exhibit in its text.